`extra_usage_spend_limit_created`, `extra_usage_spend_limit_updated` and `extra_usage_spend_limit_deleted` are three activity types in the Claude Compliance API activity feed, which is read with `GET /v1/compliance/activities`. They record, in that order, the creation, the update and the deletion of a usage credit spend limit. All three carry a `spend_limit_id` field holding the tagged ID of the spend limit involved. That field is optional and nullable, so a consumer should be ready for it to be missing or null.